A pilot customer of an unreleased data-labeling tool wants to run a large batch and asks to allow $500 for the month. The connection screen won't accept the figure, and the customer's finance admin can't lift the limit either.

The tool's Linked billing app (Claude Platform OAuth beta) isn't live, and stricter spend cap rules hold while an app is in testing, in review, or not approved. A spend cap limits what the developer can bill that customer monthly. During those statuses:

- The approval page requires a cap of $50 USD or less.
- Its amount field is prefilled with $50 USD.
- **Continue without a limit** doesn't appear.
- Removing the cap in the Claude Console isn't possible.
- The highest cap a customer can set is $50 USD.

The pilot customer can raise the cap after the app goes live.